**Q: I don't have Apollo or HubSpot, or any tools hooked up. My understanding is that grow-pipeline still works with just a customer export. Is that right?**

That's right. The `grow-pipeline` skill in Anthropic's Small Business plugin counts a run with no connectors as "a real run." Web research plus an uploaded customer CSV go in. A ranked prospect list and drafted outreach come out for you to send by hand, and the log of who was contacted lives in a spreadsheet.

Connectors, the links to outside tools, extend what it does. Apollo (or Clay) plus HubSpot is the full path. Adding a mail connector, either Gmail or Microsoft 365, adds the ability to send the messages rather than only draft them.